A second reviewer can only check a risk acceptance in Security posture if they hear about it. Filtering the Compliance API Activity Feed on status alone would also catch automatic changes: an attestation that ends (`lapsed`) retains its status even though nobody accepted anything. Removing `system_actor` activities leaves those out, and the status value to match in your SIEM (security information and event management system) is `accepted_risk`:

```sql
type == "org_security_control_attestation_updated"
AND status == "accepted_risk"
AND actor.type != "system_actor"
```